**Clearing unfinished output from the screen after a refusal**

A user may be looking at partial output that Claude was producing at the moment it refused. If the application retries the turn on another model with a resumption token, that unfinished piece should come off the display, because the new model has no view of it. The choice of `messages` makes no difference here, since taking over and starting again both exclude it. Under Resumable Messages, the Claude API beta with header `resumption-2026-10-08`, this piece is called the incomplete block.